**Comparison: base44-cli and base44-sdk**

The Base44 plugin, which is listed in the Claude plugin marketplace on claude.com, describes itself with the line "Build and deploy Base44 full-stack apps with CLI project management and JavaScript/TypeScript SDK development skills". The two halves of that line match the subjects of two skills in the plugin, base44-cli and base44-sdk. CLI stands for command-line interface, and SDK stands for software development kit.

| | base44-cli | base44-sdk |
|---|---|---|
| Subject | The base44 CLI | The base44 SDK |
| How the listing describes it | Used for everything related to base44 projects | The library to communicate with base44 services |
| Role toward resources | Configuring them, and actions such as creating them | Communicating with them as remote resources |
| Resources named | Entities, backend functions, realtime actors, AI agents | Entities, backend functions, realtime actors, AI agents |

Both descriptions name the same four kinds of resource, and they differ in what is done with them. With the CLI, a developer handles resource configuration, initialization, and actions such as resource creation. The listing stresses that breadth by writing that the CLI is used for "EVERYTHING related to base44 projects". With the SDK, a project communicates with those resources remotely. Configuring a backend function thus falls under base44-cli, while communicating with that backend function from within a project falls under base44-sdk.